The Claude Academy connector is a Model Context Protocol (MCP) server hosted at https://academy.claude.com/mcp. It gives Claude access to Claude Academy, Anthropic's free learning site for Claude, through four tools: `search_academy`, `get_content`, `list_content`, and `show_content`. All four are read-only. Between them, Claude can find a course on a topic, browse what is available for a product, or open a tutorial and work through it with the user.